**Reference card: which Claude API control governs which kind of output**

Output tokens are spent on different things, and each kind of spending has its own control. Choosing the wrong one either fails to save money or breaks the request.

**The visible answer is too long.** The control is the prompt. State the exact shape that the output must take, and where possible include an example of it. An instruction such as "reply with the file name, a colon, and one sentence" followed by a sample line is more precise than a general request for brevity.

**The reasoning is too long.** The control is the effort parameter, `output_config.effort`, on models that expose it. Effort scales thinking and tool-call depth without changing the model, and lowering it trades capability for cost. Turning thinking off is not a safe shortcut: some current Claude models answer a disabled or budgeted `thinking` configuration with a 400 error. Confirm what the target model supports before editing `thinking` at all.

**The model explains at length why it cannot do the task.** The control is a stop sequence, a registered string that ends generation when the model emits it. Pick a sentinel such as `<CANNOT_REVIEW>`, tell the model to emit it when it cannot proceed, and register it. The response ends there, and the explanation is never generated. This exit depends on the content of the response rather than on its length.

**A response might run on without limit.** Only this case belongs to `max_tokens`. It is a backstop that the model cannot see, so it shapes neither the answer nor the reasoning. A response that reaches it is simply cut off mid-thought and returns `stop_reason: "max_tokens"`.